**I learned cosine similarity while building RAG for Claude, but my vector database's docs talk about "cosine distance". Same thing? Is higher still better?**

They are related, but they point in opposite directions. Cosine distance, a term you will often see in vector database documentation, is calculated as `(1 - cosine similarity)`, where cosine similarity is the cosine of the angle between two vectors.

With distance, values close to 0 mean high similarity, and larger values mean less similarity. A chunk with cosine similarity 0.983 to the query has a distance of 0.017, while one at 0.398 has a distance of 0.602. In your retrieval-augmented generation (RAG) pipeline, the smaller distance marks the better match.